"Building verification loops in Claude Code with skills" is an article by Delba de Oliveira, published on claude.com on July 22, 2026. It explained how developers can take the manual checks they already perform on Claude's work and encode them as skills, which are markdown instruction files that Claude Code follows. Once a check exists as a skill, Claude can close its own feedback loop, and the developer can work on something else while Claude iterates.